How does a C# program get back a script that a Claude Managed Agents agent (beta) produced? If the agent saved it in `/mnt/session/outputs/`, the program asks for the list of files tied to that session and then downloads entries one at a time. Expect a delay of up to a few seconds between the session turning idle and a file appearing, and list again when an expected one isn't there. The listing method sits under `client.Beta`, while the download method is called on `client.Files`:

```csharp
var files = await client.Beta.Files.List(new() { ScopeID = session.ID, Betas = ["managed-agents-2026-04-01"] });
// then, for each downloadable file in files.Paginate():
using var download = await client.Files.Download(file.ID);
```